A newsletter tool lets Claude launch a bulk send that takes minutes, and the developer wants it unavailable once it has run. Deleting the tool from the request is the obvious move.

On the Claude Messages API, that returns a 400 error when the tool had an async call, meaning one answered with `status: "running"` and finished later. Keep the custom tool's definition and withdraw the tool with a `tool_removal` block instead. That block belongs to mid-conversation tool changes, a beta feature.

On a model without mid-conversation tool changes, answer further calls with a `failed` result that says the tool is gone:

```json
{
  "type": "tool_result",
  "tool_use_id": "toolu_05",
  "content": "This tool is no longer available.",
  "status": "failed"
}
```

The `content` of a `failed` result must be non-empty text, and the block can't also carry `is_error`.